**Q: If I name a `shared` key `vocabulary` in the k12-lesson-differentiation skill's `differentiation.json`, it gets formatted as a vocabulary list automatically, right?**

It does not. In Anthropic's k12-lesson-differentiation skill, key names in `shared` carry no special rendering, so vocabulary has to be composed as a block, such as a `table`. The one exception is `standard`, which assembles `standard_code` and `standard_text`. A key's value can be a string, a block, an array of blocks, or a faceted object with separate teacher and student versions, where the student facet may be null and stimulus blocks are optional:

```
<any key you choose>: string
 | block | block[]
 | {teacher: …, student: … or null, stimulus?: block[]}
```